**Why bother with a federation profile for Terraform? Plain federation env vars look simpler.**

The variables can break `terraform apply`. With Anthropic's Terraform provider (beta) on the Claude API, an apply connects twice. A Workload Identity Federation profile saves the access token from the first connection, so the second one can use it. `ANTHROPIC_FEDERATION_RULE_ID` and the other federation environment variables don't save that token. They therefore fail wherever the API accepts an identity token only once, which is the default on GitHub Actions.

Set up a federation profile and point the pipeline at it through `ANTHROPIC_PROFILE` rather than configuring federation through those variables.